**Branches and file versions in General Translation: can Claude handle those through the connector?**

Yes. The General Translation connector lets Claude manage branches, file versions and tags within a project on General Translation, the AI localization platform for software teams. Tools in this area include `create_project` and `get_project` at the project level, along with `create_branch`, `list_branches` and `list_branch_files` for branches and the files on them. Claude works only within the organizations and projects that your General Translation account can reach, and any tool that changes files asks for confirmation before it runs.